**Connector-backed artifacts and credentials**

A connector-backed artifact is a web page that Claude Code publishes to claude.ai and that calls MCP connectors each time someone views it. The page never sees anyone's credentials. When it needs data from a connector, such as a GitHub connector supplying open pull requests, claude.ai makes the call on the page's behalf. Pages of this kind need Claude Code v2.1.209 or later, and they are available on Pro, Max, Ultra, Team, and Enterprise plans.